**Q: Am I right that a bad diagnosis or procedure code makes the anthropics/healthcare prior auth skill pend the request instead of denying it?**

That's right. In the Prior Authorization Review skill, the decision policy file rubric.md makes an invalid code an automatic PENDING, so that code clarification or a corrected submission can be requested. The rule applies to ICD-10 diagnosis codes and to CPT/HCPCS procedure codes alike. The Intake & Assessment subskill tells Claude to show an error giving the code, its type and the reason, and then to offer three choices:

1. Provide a corrected code and retry validation.
2. Continue, in which case the recommendation will be PENDING per the rubric.
3. Abort the review.